A coding-bootcamp platform runs an agent that repairs students' broken exercises. Its developer reasons that letting the agent phone a second model for hints would shorten the work and lower the bill.

Claude Platform offers this pattern as the advisor strategy, built on the advisor tool, but Anthropic's tests found no saving. On a coding benchmark it cost about 2.1 times as much as the model working alone and added about 1.4 extra calls per attempt. The quality result was thin too: a small gain on coding that may be chance, and a loss on chart reading.

For lower spend, the developer should try earlier levers such as prompt caching or lower effort. If the advisor is tested anyway, some tokens appear only in `usage.iterations`, so cost should be summed there, with `advisor_message` entries priced at the advisor model's rates.